**I found a mistake in my rubric halfway through tuning. Can I fix it and just use the new one from the next round on?**

Using it only going forward isn't enough. If you change an eval rubric partway through hill-climbing a Claude-powered app, three things follow:

1. Re-grade everything, including every earlier variant. This can be done from stored outputs.
2. Quantify the shift. Before overwriting, compare old and new grades: how many cases moved, and whether the ranking of variants changed.
3. Decide, with whoever owns the app, whether the existing rounds still stand.

If the previous best variant is still best and its lead over baseline held, keep going. If the ranking flipped or the lead collapsed to noise, those rounds were tuned to the wrong signal, and restarting from baseline is the proposal to make.